**Q: Does the Wolfram Alpha LLM API output that Claude receives include any code, or a way to view the same result in a browser?**

Both showed up in the Claude Cookbook recipe "Using the Wolfram Alpha LLM API as a tool with Claude", dated April 3, 2024 and written with the Anthropic Python SDK. For the query about the five largest countries by population, the Flags section carried a snippet labeled "Wolfram Language code:", beginning `Dataset[EntityValue[`. That was the only section of that result with such a snippet. The text closed with a link to the Wolfram|Alpha website result for the identical query:

```
https://www6b3.wolframalpha.com/input?i=What+are+the+5+largest+countries+in+the+world+by+population%3F
```

The snippet and the link were ordinary parts of the plain-text string that the recipe returned to Claude as the tool result.